**`CLAUDE_PROJECT_DIR` for MCP stdio servers in Claude Code**

`CLAUDE_PROJECT_DIR` is an environment variable that Claude Code hooks already received. Version 2.1.139, released May 11, 2026, began placing it in the environment of MCP (Model Context Protocol) stdio servers too, so that they matched hooks. The same release allowed plugin configs to refer to it inside commands with this placeholder:

```
${CLAUDE_PROJECT_DIR}
```